**`custom_id` and `params` in a Message Batches request**

`custom_id` and `params` are the two keys of every request dictionary in the Claude Cookbook's Python tutorial for the Message Batches API (October 8, 2024). The `custom_id` value is a string that labels the request. The `params` value is an object with the Messages parameters for that request: `model`, `max_tokens` and `messages`. This request asks `claude-sonnet-5-5` one question and sets `max_tokens` to 1024:

```python
question = "How do solar panels convert sunlight into electricity?"
request = {
    "custom_id": "question-0",
    "params": {
        "model": "claude-sonnet-5-5",
        "max_tokens": 1024,
        "messages": [{"role": "user", "content": question}],
    },
}
```